**Required fields of `EventOccurrence`**

`EventOccurrence`, the delivered-event object in the Model Context Protocol (MCP) Events extension (SEP-3415, Final, created 2026-10-05), requires four fields. `eventId` is a string identifier, `name` is the event type name, `timestamp` is an ISO 8601 string for when the event occurred, and `data` is an object conforming to the type's `payloadSchema`. An optional `_meta` object is reserved for protocol and extension metadata, outside `payloadSchema`.

```jsonc
{
  "eventId": "evt_001",
  "name": "email.received",
  "timestamp": "2026-02-19T15:30:00Z",
  "data": {
    "messageId": "msg_xyz",
    "from": "dsp@anthropic.com",
    "subject": "MCP spec review",
    "receivedAt": "2026-02-19T15:29:58Z",
  },
}
```